**Two ways to look up a compartment ID**

*Compartment ID for a Claude workspace: console only, or API too?*

Both. The compartment ID is the value that names a workspace in a workspace-limited AWS KMS key policy for Anthropic CMEK (customer-managed encryption keys).

Through the API, call the Get Workspace endpoint and read the `compartment_id` field.

In the Claude Console, go to the Data retention page at https://platform.claude.com/data-controls/retention. Pick the workspace in the dropdown menu at the top of the page, then copy the **Compartment ID** shown under **Encryption key**. Check the dropdown before copying so that you take the right workspace's value.

Claude Enterprise organizations are different: they have one compartment ID, which is found in claude.ai on the Data and privacy page under **Organization settings**.